Long-running tools on Model Context Protocol (MCP) servers reached through a Claude Enterprise MCP tunnel should be made safe to repeat. The tunnel lets members use a private server from claude.ai as a custom connector, and a call over it can be interrupted. The tunnel's limits for MCP servers cover such interrupted calls.